**Q: I've written plenty of API wrappers. What problem does MCP actually solve that justifies learning it?**

The problem is volume. Consider connecting Claude to GitHub, which covers repositories, pull requests, issues, projects, and much more. Each operation that Claude should be able to perform needs a tool schema and a function behind it, so a complete GitHub integration means authoring a very large number of both. You then have to test and maintain all of that code as well as write it. The Model Context Protocol (MCP) addresses this by moving tool definitions and execution to dedicated MCP Servers, where the schemas and functions are already implemented.